Installing only the GitHub App for Claude Code, with no GitHub Actions workflow, became possible in release 2.1.187. The workflow and secret steps can be skipped from that release on, because workflow setup is no longer a required part of the process. The command that was changed to allow this is `/install-github-app`.